Taylor Malmsheimer, COO of the AI workforce transformation company Section, described a gap between AI's arrival and workers' readiness in Anthropic's case study on the company. Malmsheimer said, "AI is crashing into the workforce, but the workforce isn't ready." The supporting figure came from Section's own data, which indicated that less than 10% of workers were AI-proficient.